Subdirectory `REVIEW.md` files, which add review checks for parts of a repository in Claude Code's Code Review, have a combined size limit. For the paths that a pull request changes, keep them within 150,000 bytes in total. The root `REVIEW.md` is not part of that total. If the check run reports that some of the files didn't fit, shorten them.